**I'm drawing a status badge for each session in our dashboard and want webhooks to drive it. Which events map to which states?**

For Claude Managed Agents (webhooks are in beta), four session status events give you the badge:

- `session.status_run_started`: the agent began running. It fires on every transition to `running`, so expect it more than once per session.
- `session.status_idled`: the agent is waiting for input.
- `session.status_rescheduled`: a transient error occurred and the session is retrying automatically.
- `session.status_terminated`: the session ended through an unrecoverable error or because it was archived.

If the dashboard also reads the session's SSE event stream, keep a mapping between the two vocabularies. The stream calls the first two `session.status_running` and `session.status_idle`, so one string comparison won't match both.